To bring your own workflow into claude.ai as a reusable package, two conditions apply: the plan is Pro, Max, Ultra, Team or Enterprise, and code execution is turned on. With both met, you put the instructions and resources into a zip file and upload it. What you have added is a custom Skill, the user-created kind of Agent Skill.